**I'm new to this. If my quick question in Chat turns into a bigger job, will Claude spin up a coding session or a background agent by itself?**

It won't. A Chat conversation in Claude Desktop on third-party (3P) can't escalate into an agentic session, because the tools that launch Code sessions or dispatch background agent tasks are removed from it. Chat is meant for quick questions and drafting and has a deliberately small set of tools.

When your request needs capabilities that Chat doesn't have, Claude tells you so and suggests starting a task instead. Tasks and Code sessions have access to folders you grant and a code-execution environment, and you start them yourself.